**Q: An old script of mine finds Datadog metric names with `/api/v1/search`. That's still the recommended way, right? I'd also like to see which tags a metric has.**

No. The `datadog-api` skill's endpoint reference, in Anthropic's claude-tag-plugins repository, marks `GET /api/v1/search` (called with `q=metrics:<prefix>`) as deprecated in favor of `GET /api/v2/metrics`. The v2 call lists tag-configured or queryable metrics and accepts `filter[configured]`, `filter[tags_configured]`, `filter[queried]` and `window[seconds]`. Those bracketed parameters need `curl -g`. For the names of actively reporting metrics, use `GET /api/v1/metrics` with `from` in unix seconds.

Tags have two endpoints. `GET /api/v2/metrics/{name}/tags` returns the tags configured on a metric, while `GET /api/v2/metrics/{name}/all-tags` returns all tag keys and values that are actively reporting.